`provider_config.azure` configures an Azure key for `anthropic_external_key`, the CMEK external key config resource of the Anthropic Terraform provider. It takes `tenant_id` (Azure AD tenant ID), `key_name` (name of the key within the vault), `vault_uri` (Key Vault data-plane URI, either `https://{vault-name}.vault.azure.net` or `https://{hsm-name}.managedhsm.azure.net`) and `client_id` (Azure AD application ID). Omit `client_id` to use Anthropic's multitenant app, and provide it only if using a single-tenant app registration in the customer's directory.

```terraform
provider_config = {
  azure = {
    tenant_id = "<tenant_id>"
    key_name  = "<key_name>"
    vault_uri = "https://{vault-name}.vault.azure.net"
  }
}
```